**Create Skill on Google Cloud (Anthropic managed)**

On Google Cloud (Anthropic managed), the beta Create Skill endpoint lives under the host `claude.googleapis.com`. Its path names the project, the `global` location and the workspace, and ends in `/invoke/v1/skills`. The request posts multipart form-data, sends `anthropic-version: 2026-10-21`, and authenticates with a bearer token printed by `gcloud auth application-default print-access-token`.

```bash
curl https://claude.googleapis.com/v1/projects/$ANTHROPIC_GOOGLE_CLOUD_PROJECT/locations/global/workspaces/$ANTHROPIC_GOOGLE_CLOUD_WORKSPACE_ID/invoke/v1/skills \
    -H 'Content-Type: multipart/form-data' \
    -H 'anthropic-version: 2026-10-21' \
    -H "Authorization: Bearer $(gcloud auth application-default print-access-token)" \
    -F 'files[]=@/path/to/file'
```